# Claude Design: what it is and what it depends on

Claude Design is a way for a team to produce on-brand designs, prototypes, and interactive microsites by talking with Claude. It is offered on the Free, Pro, Max, Ultra, Team, and Enterprise plans. Team and Enterprise organizations have it switched on by default.

Four kinds of work are typical. A person can describe a user interface in words and receive a working interactive prototype. A person can ask for a microsite or landing page, which Claude Design builds as a polished single-page site. Revision happens through inline comments: someone annotates the design directly on the canvas and asks Claude to implement the changes. When the design is ready for engineers, its design intent can be exported for use with Claude Code or with the development workflow the team already has.

Presentations belong to a different tool. Claude Slides builds on-brand decks from notes, reports, or an existing conversation, and it exports them to PowerPoint or PDF. Its setting in Organization settings > Artifacts is separate from the one for Claude Design.

How well the output matches a brand depends on the organization's design system, which captures its brand, typography, color palette, and component patterns. Having an experienced designer set that system up is the single most important preparation for a rollout, because once it is in place every project the team creates reflects the brand automatically. An organization that uses Claude Design without one still gets designs that function, but they are generic and don't look like the company's own work. For that reason the rollout has a natural order: design system setup first, broader access second.